**My client connects to several MCP servers, and I've been wondering about how a tool is identified across them. Is that on anyone's radar from the security side?**

It is. "Tool identity across servers" is one of the items on the current discussion agenda of the Model Context Protocol (MCP) Security Interest Group. Its status is Open, and nobody has been assigned as its champion, so the group lists it as a subject under discussion without a named person driving it. The group is open to anyone and is looking for contributors who help drive work forward. You can take part through the `#security-ig` channel on the MCP Contributors Discord or add the topic to the agenda for the monthly call.